An IT manager at a furniture retailer keeps hearing the same three questions from approvers: why do this, whom does it touch, and what could go wrong? The template of the change-request skill (`/change-request`) in Anthropic's Operations plugin gives each question its own section.

Business Justification explains why the change is needed, with cost savings, compliance, efficiency and risk reduction as the template's examples.

Impact Analysis is a table that rates four areas as High, Med, Low or None, with details for each: Users (who is affected and how), Systems (what systems are affected), Processes (what workflows change) and Cost (budget impact).

Risk Assessment lists each risk on its own row:

```markdown
| Risk | Likelihood | Impact | Mitigation |
|---|---|---|---|
| [Risk] | [H/M/L] | [H/M/L] | [How to mitigate] |
```